Unit tests for a locksmith's quote-drafting tool assert that conflicting login settings produce a `TypeError`. On the Python `anthropic` SDK v2 (Claude API version `2026-10-21`) those tests fail.

The exception is now `ValueError`, and it covers more cases. It is raised when two or more of `api_key`, `auth_token`, `credentials`, `config`, and `profile` appear in the constructor, or in a single `copy()` or `with_options()` call. Arguments set to `None` aren't counted. In v1 the error was `TypeError`, and only for two of `credentials`, `config`, and `profile`.

```python
client = Anthropic(api_key=key, auth_token=token)  # raises ValueError in v2
```

The tests should expect `ValueError`, but not for every client class. Platform clients keep their own rules: `AnthropicAWS` accepts `auth_token` next to `api_key` without an error and sends the key.